**Keeping one team's sessions while others expire**

An events agency clears idle sessions after a short time, but its conference planners return to their chats and tasks once a year. They have been opening each old session by hand to keep it around.

Their administrator can keep these sessions through configuration in Claude Desktop on third-party (3P), the same method used for a legal hold. She changes the idle periods `chatSessionRetentionDays`, `taskSessionRetentionDays`, and `codeSessionRetentionDays` for those users, in the source that their devices get their configuration from. The longest period is `3650`.

An older configuration may have `coworkSessionRetentionDays`, the earlier name of `taskSessionRetentionDays`. In that case she changes the value under that name, and if both names appear, she changes both. Other deletions continue, such as users deleting their own sessions and Claude Code's own cleanup.